`anthropic.Message{}` serves as the starting value for collecting a streamed reply in the Claude API Go SDK. Inside the `for stream.Next()` loop, `message.Accumulate(stream.Current())` takes in each event and returns an error that the code checks right there. A second check, on `stream.Err()`, follows the loop. At that point `message.Content` contains the complete response.

```go
stream := client.Messages.NewStreaming(ctx, params)
defer stream.Close()
message := anthropic.Message{}
for stream.Next() {
    if err := message.Accumulate(stream.Current()); err != nil { log.Fatal(err) }
}
if err := stream.Err(); err != nil { log.Fatal(err) }
// message.Content now has the complete response
```